**Q: I've clicked through every organization setting and still see no telemetry toggle for the Claude Science desktop app. Is it impossible to disable?**

It can be disabled, but telemetry has no organization setting. Use device configuration instead. Device configuration for the Claude Science desktop app turns off telemetry, error reports, and feedback. It can also relocate the local data folder, which holds conversation history, project files and artifacts, saved memory, most settings, and stored credentials.

For context, telemetry and error reports carry app, device, and timing data, plus account and organization identifiers on telemetry events. They contain no conversation content, file contents, or file names.

Access to the standalone app ended on December 16, 2026 (January 8, 2027 for Enterprise).